Budgeting cloud resources for a solar-installation proposal writer, a developer hears that copies of the tool's Claude prompts and responses may be stored, and wonders whose project the storage would sit in.

The feature being discussed is Enterprise Frontier Safeguards (EFS) on Google Cloud's Agent Platform. Under EFS, the copies are encrypted and held in Cloud Storage buckets inside the customer's own Google Cloud project, so the buckets belong in this company's resource plan. Only the prompts and responses that EFS covers are copied. Coverage is limited to the endpoints and models listed in the setup guide from the Anthropic account team, and batch prediction is excluded.

EFS is in beta. It also must not be used for traffic that includes protected health information (PHI), even under a Business Associate Agreement (BAA) with the cloud provider. A company that has a BAA with Anthropic cannot currently get EFS on this platform.